**A request that stays in the queue**

Picture a review job that lists pending spend limit increase requests for a Claude Enterprise organization and keeps finding one from a member whose cap an admin already raised. Nothing has malfunctioned. A member's request for a higher limit isn't resolved when their cap is written directly. The admin most likely used `POST /v1/organizations/spend_limits`, the Spend Limits API endpoint that stores the member's individual override and leaves any pending request untouched.